A purchasing manager in Gdańsk is about to sign with a new supplier and pay an invoice to a bank account she has never seen. She wants to know who may represent the company, who ultimately owns it and whether the account checks out.

The `podmioty` skill in the Lawtern plugin for Claude verifies a counterparty, client or company in registers through Lawtern. For representation, it covers KRS, both the extract and the history of representation. For ownership, it covers beneficial owners in CRBR. For the payment question, it covers the VAT White List (Biała Lista VAT) and the bank account. The registers named in the listing also include CEIDG, REGON and VIES. Lawtern's marketplace listing states that its answers are informational and do not constitute legal advice, and that applies to these checks as well.